A controller at a furniture manufacturer was asked by two clerks whether they could use an AI assistant to look up company finance records. She had two questions before agreeing. Could the assistant change anything, and would a clerk see more through the assistant than through a normal login?

BILL's listing in the Claude marketplace answers both for the BILL integration. Access is read-only, so Claude can look up records in BILL but cannot alter them. The integration also runs as each signed-in user, with what the listing describes as "same data, same access, same permissions as BILL itself." A clerk who connects BILL to Claude therefore reaches the data that the clerk's own BILL permissions allow. If the two clerks have different permissions in BILL, that difference carries over when each works through Claude.